A teaching assistant keeps the newest Python on her machine and has an older one alongside it. Before setting up an agent benchmark for a lab, she has to decide which of the two to build on.

For tau2-bench, Sierra's benchmark for agentic tool use, the setup guide of Anthropic's Picking the Right Model workshop prefers Python 3.12 when it is available, even though `pyproject.toml` permits both 3.12 and 3.13. Python 3.13 removed the `audioop` module from the standard library, and tau2's base install imports it unconditionally. Without a backport, every `tau2 run` on 3.13 crashes with `ModuleNotFoundError: No module named 'audioop'`.

If she ends up on 3.13, a second step is mandatory, and it comes after the main install:

```bash
pip install -e .
pip install audioop-lts
```

On Python 3.12 the `audioop-lts` package is not needed.